**`content_scan.status` of `errored`**

In the Plugins API, `errored` is the `status` a plugin version's `content_scan` object shows when the content scan ended in an error. The object then carries no `assessment`. Its `reason` field explains why the scan errored, and it does not describe a concern found in the files. Because `reason` names the main concern when a scan is `completed` with `fail`, read `status` first so you know which meaning applies.